**Q: How do income statement labels in a 10-K translate to the model's rows in the 3-statement-model skill?**

The skill's SEC filings reference, in the model-builder plugin of Anthropic's anthropics/financial-services repository, takes these lines from the Consolidated Statements of Operations. Net revenues or Net sales becomes Revenue. Cost of goods sold becomes COGS. Selling, general and administrative becomes SG&A, and Depreciation and amortization becomes D&A. Further down, "Interest expense, net" maps to Interest Expense, Income tax expense maps to Taxes, and Net income carries over as Net Income. That makes seven model lines in all, and either revenue label feeds the same Revenue row.